`TaskCreate`, the Task tool that adds a todo in a Claude Agent SDK session, does not carry the new task's ID in its input. The ID arrives afterward, on the user message that holds the matching `tool_result` block, as `task.id` inside that message's `tool_use_result` field. An application needs it to connect later `TaskUpdate` calls to the task. In TypeScript, for the user message answering a `TaskCreate` call:

```typescript
const out = message.tool_use_result as { task?: { id: string } };
const taskId = out?.task?.id;
```